**Q: Could someone show me a complete TypeScript Agent SDK example where Claude builds and tests my project inside the sandbox? Partial snippets keep confusing me.**

This one enables the sandbox, auto-approves Bash commands while it is on, and sets `allowLocalBinding`, which on macOS lets processes such as dev servers listen on ports and connect to localhost:

```typescript
import { query } from "@anthropic-ai/claude-agent-sdk";

try {
  for await (const message of query({
    prompt: "Build and test my project",
    options: {
      sandbox: {
        enabled: true,
        autoAllowBashIfSandboxed: true,
        network: {
          allowLocalBinding: true
        }
      }
    }
  })) {
    if ("result" in message) console.log(message.result);
  }
} catch (error) {
  console.log(`Session ended with an error: ${error}`);
}
```

Keep the try/catch. A single-shot `query()` throws after yielding an error result, such as when the sandbox can't start, and `failIfUnavailable` defaults to `true`.